**I wrote a loop that indexes `tool_actions[0]` in the Claude Code usage data and it fails. I thought it was an array like `model_breakdown`?**

`tool_actions` is a map keyed by tool type, so there is no index zero. In records from the beta endpoint `GET /v1/organizations/usage_report/claude_code` (Get Claude Code Usage Report), the tool name is the key and the value is an object of counts:

```json
"tool_actions": {
  "edit_tool": {"accepted": 25, "rejected": 3},
  "multi_edit_tool": {"accepted": 12, "rejected": 1},
  "notebook_edit_tool": {"accepted": 5, "rejected": 2},
  "write_tool": {"accepted": 8, "rejected": 0}
}
```

The keys `edit_tool`, `multi_edit_tool`, `notebook_edit_tool` and `write_tool` are the ones in this sample response. Iterate over the map's key and value pairs, or look a tool up by name, as in `tool_actions.edit_tool`.